**Your system prompt as reading material**

A system prompt written for a coding agent also reaches the stronger model that the agent consults, but as part of a quoted transcript, next to the tool definitions, previous turns, tool results and the agent's text in the current turn. The consulted model's own system prompt comes from Anthropic. It can see which tools exist but cannot call them, and it has no context management. These are the working conditions of the advisor model in the advisor tool, a Claude API beta.